**Runbook: creating a vault credential from a generated body with `ant`**

*Scope.* Use this procedure when a program produces the request body for `ant beta:vaults:credentials create`, a beta command in Anthropic's `ant` CLI. The command's required `auth` field holds a secret, which changes how the body should be delivered.

*Step 1: finish generating before `ant` starts.* Never connect the generator directly, as in `python3 gen.py | ant ...`. The CLI checks stdin once and gives it no more than 10 ms; output that has not begun to arrive by then is not read. Capture the output in a variable, and chain with `&&` so that a failed generator prevents the call.

*Step 2: avoid the usual here-string.* For ordinary bodies the pattern is:

```sh
body=$(python3 gen.py) && ant ... <<<"$body"
```

A here-string can place its contents in a temp file, though, so it is the wrong carrier when a required field contains a secret.

*Step 3: pipe with `printf`.*

```sh
body=$(python3 gen.py) && printf '%s' "$body" | ant beta:vaults:credentials create ...
```

*Why a pipe is acceptable here.* `ant` may still miss a piped body, but `auth` is required and travels in that body. If the body is missed, the command stops and sends nothing.

*Do not generalize step 3.* On a command whose required fields are all supplied some other way, a missed body causes no failure. `ant` silently sends the request without it, and the success tells you nothing about whether the body arrived. Reserve the `printf` pipe for bodies in which a required field holds a secret, and use the here-string for other generated output.